**Deciding which controls to grey out**

An HR onboarding assistant has a chat box, approve and deny buttons, and a stop button. After a session reaches its spending cap, anything typed into the chat box produces an HTTP 400, and the front-end developer wants to know what to disable.

The assistant runs on Claude Managed Agents. A session paused at its budget (`stop_reason: budget_reached`) takes only settle events, meaning events that do not start new work. There are four:

- `user.tool_confirmation`
- `user.tool_result`
- `user.custom_tool_result`
- `user.interrupt`

Any event that would begin new work is refused, and `user.message` is one of those. The 400 error names the accepted list. So the chat box should be disabled until the budget is raised above the consumed list cost or removed. The stop button's `user.interrupt` still gets accepted, but with all threads paused at the cap it is ignored.